Consider five jobs: a batch of API operations that branches on its first results, database query output that is aggregated and then queried further, big CSV, JSON or XML files with metadata to parse, health checks on many entities that follow from an initial scan, and financial analysis and reporting built on sequential lookups. Each involves bulk data or calls that depend on earlier ones. All five are suggested uses for Programmatic Tool Calling (PTC), the Claude API technique in which Claude's code calls tools inside the code execution environment.